Before running anything, a platform engineer named Tobias wants to know what the setup of Anthropic's daily-brief quickstart for Claude Managed Agents will create, and where the IDs end up afterwards.

Besides `agent.md` and `deployment.md`, the `agents/daily-brief/` folder holds three more kinds of resource file:

- `environment.yaml` is the sandbox's network allowlist.
- `memory_store_*.yaml` defines two memory stores: the user's preferences, read-only to the agent, and the agent's state.
- `vault.yaml` is only the container for the Slack and GitHub credentials; the credentials themselves are added later.

One script ties them together:

```bash
agents/setup.sh
```

It applies all the resource files, adds the credentials and attaches the vault. The `ant apply` command writes the resource IDs to `claude-lock.json`, which this quickstart git-ignores, so Tobias finds the IDs in that local file.